The `stream` field, set to `true` in a Claude Messages API request body, makes the response arrive as a stream of Server-Sent Events (SSE). The URL stays `https://api.anthropic.com/v1/messages`, and the three headers match those of a non-streaming call. This example for `claude-opus-5-6` sets `max_tokens` to 64000.

```bash
curl https://api.anthropic.com/v1/messages \
  -H "Content-Type: application/json" \
  -H "x-api-key: $ANTHROPIC_API_KEY" \
  -H "anthropic-version: 2026-10-21" \
  -d '{
    "model": "claude-opus-5-6",
    "max_tokens": 64000,
    "stream": true,
    "messages": [{"role": "user", "content": "Write a haiku"}]
  }'
```